**Advisor tool compatibility: batches and context editing**

The advisor tool (`advisor_20260301`, beta on the Claude API), which lets an executor model consult a stronger model, is supported in batch processing, where `usage.iterations` (the per-iteration token breakdown) is reported for each item. Context editing carries two caveats. `clear_tool_uses` is not fully compatible with advisor tool blocks. `clear_thinking` with any `keep` value other than `"all"` causes advisor-side cache misses, which raises cost and leaves advice quality unchanged.